Submissions to a film festival arrive as free-form emails. The intake script asks Claude for title, director and running time as JSON, begging in the prompt for "no extra text," and the database import still breaks when a field name drifts.

Structured outputs, a Claude Platform feature, replaces the pleading: you give a JSON schema, and Claude's response follows it.

The script already has a type describing a submission, so hand-writing a matching schema would duplicate it. The typed structured output helpers, SDK helpers for the Messages API, avoid that in both directions. They build the JSON schema from a type in your code, and they parse Claude's response back into that same type. The intake script defines its submission type once and receives a value of that type to insert.